**This research agent searched the web fine on its own. Since I added it to a coordinator's roster in Claude Managed Agents, it's `url_not_allowed` every time. Why?**

Compare the two `allowed_domains` lists. Once an agent runs as a subagent in a multiagent session (beta), its `web_search` and `web_fetch` calls are bound by the coordinator's current lists too, and allow-lists intersect. If your researcher's list and the coordinator's list are disjoint, no domain survives. The tool remains present on the agent, which makes this confusing, yet every call fails with `url_not_allowed`.

The fix is to keep each roster agent's allow-list inside the coordinator's: add the researcher's domains to the coordinator's list, or limit the researcher to domains already there. Block-lists union, so check the coordinator's `blocked_domains` as well.